The OpenTelemetry events `tool_result` and `tool_decision` in Claude Code both gained `tool_use_id` in version 2.1.119, and `tool_result` also gained `tool_input_size_bytes`. The status line was extended in that release too. The JSON that Claude Code supplies to the status line on stdin now includes `effort.level` and `thinking.enabled`.